**Wiring Approve and Reject buttons to a Claude Managed Agents session in Python: what do they send?**

*The call's `evaluated_permission` is `ask`, and I have the event object.*

Both buttons send a `user.tool_confirmation` event. Put the tool call event's ID in `tool_use_id`, and set `result` to `"allow"` or `"deny"`:

```python
client.beta.sessions.events.send(
    session.id,
    events=[
        {
            "type": "user.tool_confirmation",
            "tool_use_id": event.id,
            "result": "allow" if approved else "deny",
        },
    ],
)
```

Here `approved` is the boolean from your button. Managed Agents is in beta, which is why the method sits under `client.beta`.

If the event is an `agent.custom_tool_use`, the Approve path has a second step. The confirmation only grants permission, so your code must then run the tool in your own system and send its output in a `user.custom_tool_result` event.